**Getting Claude Cowork to follow your handoff template**

For Claude Cowork to use your team's on-call handoff template, and to save the finished brief and watch-list next to it, the inputs need to sit together in one place. Collect the template, the previous week's brief and the runbook index in a single folder and point Cowork at it. That folder becomes the working folder: the template is read from it, and the outputs are written back into it.